**Choosing an endpoint for tag keys and their values**

To see which tag keys an organization has, send `GET /project_tag_keys`, called List Project Tag Keys. For one key, `GET /project_tag_keys/{project_tag_key_id}` is Get Project Tag Key. Reading the values on a key's list takes `GET /project_tag_keys/{project_tag_key_id}/values`, named List Project Tag Values. Putting another value on that list uses the same path with a different method: `POST /project_tag_keys/{project_tag_key_id}/values`, or Add Project Tag Value. These requests belong to the project tags beta of the Claude Admin API, and each path follows `https://api.anthropic.com/v1/organizations/apps`.